**Telling allowlist read failures apart**

A `403` from `GET /v1/organizations/ip_allowlist`, a beta Claude API endpoint, can correspond to either of two endpoint-specific codes, `ip_not_in_allowed_range` or `sandbox_egress_restricted`, so the status alone does not separate them. A `400` can carry the code `organization_type_not_supported`. Beyond these three, the endpoint may return the API's general HTTP errors, as any method can. To find the specific code, a client reads `error.details.error_code` in the response body.